**`validate.py` and `pack.py` in a DOCX editing Skill**

`validate.py` and `pack.py` are the two Python scripts in an example Agent Skill for editing DOCX files on Claude Platform. The first checks the edited XML, and the second rebuilds the document. Together they show how a Skill with code implements a validation loop, meaning check, fix and recheck before continuing:

```markdown
## Document editing process

1. Make your edits to `word/document.xml`
2. **Validate immediately**: `python ooxml/scripts/validate.py unpacked_dir/`
3. If validation fails:
   - Review the error message carefully
   - Fix the issues in the XML
   - Run validation again
4. **Only proceed when validation passes**
5. Rebuild: `python ooxml/scripts/pack.py unpacked_dir/ output.docx`
6. Test the output document
```